Airtable offers sync integrations with other tools, according to the listing for the Airtable plugin in the Claude plugin marketplace. Five are named: Jira, Salesforce, Zendesk, Google Drive and Databricks. The listing extends the set with the phrase "and the rest of your stack," and it says that all of this is backed by enterprise governance.